Marek administers databases at a logistics firm, and his habit is to give applications an account that can only read and write rows while he applies schema changes by hand. A colleague deploying the Claude apps gateway asks him for a Postgres account, and Marek asks in return for the SQL scripts that create its tables.

He doesn't need to run any scripts, because the Claude apps gateway handles its schema itself. It runs its own Postgres migrations when it boots and when it is upgraded. A row-only account is therefore too narrow: the role used for `store.postgres_url` in `gateway.yaml` needs the rights to create tables and to alter them on the target schema. Marek grants both rights on the schema set aside for the gateway and leaves them in place after the first start, since migrations also run on upgrade.